The lead of a small team has inherited an old codebase that nobody fully understands, has almost no tests, and is due to move to a newer language version. The work is tedious, and he wonders whether one tool could take on several parts of it. Tabnine, an AI coding assistant that uses Claude, is described in Anthropic's case study as supporting developers across various aspects of the software development lifecycle, which the study credits to Claude's versatility. It helps developers understand the codebase they are working with. It also handles tedious tasks such as test generation, refactoring, and migrating code to new versions or languages. Those four items match the lead's list: learn the code, add tests, clean it up, and move it forward.